# Comparing the Five Service Account Workspace Member Endpoints

In the beta organization API of the Claude API, five endpoints handle service accounts as workspace members. They share the prefix `/v1/organizations/workspaces/{workspace_id}/service_accounts` and divide into two groups according to whether the path also names one service account.

| Operation | Method | Path |
|---|---|---|
| List Service Account Workspace Members | GET | `/v1/organizations/workspaces/{workspace_id}/service_accounts` |
| Create Service Account Workspace Member | POST | `/v1/organizations/workspaces/{workspace_id}/service_accounts` |
| Get Service Account Workspace Member | GET | `/v1/organizations/workspaces/{workspace_id}/service_accounts/{service_account_id}` |
| Update Service Account Workspace Member | POST | `/v1/organizations/workspaces/{workspace_id}/service_accounts/{service_account_id}` |
| Delete Service Account Workspace Member | DELETE | `/v1/organizations/workspaces/{workspace_id}/service_accounts/{service_account_id}` |

List and Create use the shorter path, whose only placeholder is `{workspace_id}`, the workspace's identifier. Get, Update and Delete add a second placeholder, `{service_account_id}`, which identifies the service account.

Read by method, the table shows two pairs and one single. GET appears twice: on the shorter path it is List, and on the longer path it is Get. POST also appears twice: without a service account ID it is Create, and with one it is Update. DELETE appears once, on the longer path. The method alone therefore does not identify a GET or POST call; the presence of `{service_account_id}` settles which operation it is.

Authentication is the point on which the five do not differ. List, Create, Get, Update and Delete each require an OAuth access token with the `org:admin` scope, and none of them accepts an Admin API key.